"Confirm Integration Surface" is step 1 of the Meeting SDK Windows preflight runbook in the Zoom plugin, a partner-built Claude plugin in Anthropic's `knowledge-work-plugins` repository. The integration surface is the way a project connects to Zoom. The step's first item reads: "Confirm this is a Meeting SDK embed path for Windows (not REST `join_url` only)." It precedes the checks on credentials, lifecycle order and event handling.